**Queued and processed events in Claude Managed Agents**

Events on a Claude Managed Agents session stream carry a field named `processed_at`. It holds an ISO 8601 timestamp, assigned at the moment the event finishes processing, and it lets a client distinguish an event that is waiting from one that has been dealt with.

The waiting state shows up on events that the client sends, such as `user.message` and `user.interrupt`. While one of these sits behind earlier events, its `processed_at` is `null`. After the agent processes it, the field is filled in. A single message therefore turns up on the stream twice: first with `null`, then with a timestamp.

Two departures from this sequence matter in practice.

The first concerns three types that never queue: `user.define_outcome`, `user.custom_tool_result` and `user.tool_result`. They are processed as soon as they are received, and the echo on the stream already has `processed_at` set. An interface that waits for a `null` sighting followed by a timestamped one will leave these marked as pending forever. The correct reading of a timestamp on first sighting is that the event is acknowledged right away.

The second concerns sessions that are paused at their budget. A `user.interrupt` sent in that state is accepted but ignored, and the stream never shows it in either form. Client code that waits for the echo of such an interrupt is waiting for an event that will not come.